**`reach: privileged` from shell commands marked with `!`**

`privileged` is the `reach` that the Claude Plugins API (Claude Enterprise only) assigns to a Plugin version that is not `remote` when the text of any skill or command contains a shell command marked with `!`. The reason is that Claude Code can run such a command when it loads that text. Text that could become such a command once an argument or a plugin option is filled in counts equally. Other Markdown files can count too, for example any file named `SKILL.md`, or every Markdown file if the server cannot tell which ones Claude Code would load.